**Q: Our organization had Enterprise Frontier Safeguards for internal work a while back. That means we're already cleared to offer it to customers, right?**

Not by itself. When an organization has Enterprise Frontier Safeguards (EFS) only for its own use, or had it that way in the past, your Anthropic account team needs to confirm that you can offer EFS to your customers. Get that confirmation during the access check on Claude Platform, before continuing to later setup steps such as connecting a bucket. If your company has no account team, contact the Anthropic sales team at claude.com/contact-sales instead.